**Must I list every possible stop reason in a switch before it's safe to run tools from Go?**

No, two checks cover it. In a manual tool loop with the Claude Go SDK, `anthropic.StopReasonToolUse` is the only value of `resp.StopReason` under which executing a tool call is safe. With any other stop reason, a call in the content may have been cut off, so it shouldn't run. Anthropic's example loop handles `pause_turn` (a server-side tool at its iteration limit) by re-sending, and then treats everything except `tool_use` as the end:

```go
if resp.StopReason != anthropic.StopReasonToolUse {
    break
}
```

Because the condition is written as "not `tool_use`", you never enumerate the remaining reasons. Each of them exits the loop before any tool code is reached.